Where a finished chart is saved in Anthropic's litigation-legal plugin depends on whether a matter is active. Without one, the destination is the practice-level `claim-charts/` folder. With one, `history.md` gains a one-line entry and the files land in `~/.claude/plugins/config/claude-for-legal/litigation-legal/matters/<matter-slug>/claim-charts/`. The settings for the run, namely document storage, decision posture, work-product header and the user's role, are read from `~/.claude/plugins/config/claude-for-legal/litigation-legal/CLAUDE.md`. These paths are the ones used by the `/claim-chart` skill.